**Reading a dashboard whose message and action totals shifted**

Message, tool action, and file edit totals could go up or down after November 20, 2026, and session totals could go up, or down for some users. The cause was a new session start: Claude's first successful Bash command, file creation, or file edit in a UTC day. Earlier messages went to `chat`, while later messages and in-session tool actions and file edits went to `sessions`. The affected fields were `message_count`, `action_count`, `file_edit_count`, and `sessions.distinct_session_count`, found in `chat_cowork_unified_metrics` of List User Activity in the Claude Enterprise Analytics API.